The House Blueprints for Minecraft plugin lists two components under "What's included" on its Claude marketplace page. The first is Pagespool for Litemapy, which connects to `api.pagespool.com`. The second is `house-blueprints`, meant for cases where someone wants to build something in Minecraft and needs an idea, a design, a plan or a schematic for it.